**Q: What goes on the first page of the S&P Global earnings-preview-beta report?**

Page 1 of this skill's template, from the S&P Global plugin in anthropics/financial-services, holds the executive thesis: 2-3 short paragraphs plus bullet points. There are six bullets. **EPS** sets the report's own earnings-per-share estimate against consensus, and **Revenue** does the same for revenue, each with a rationale. **Guidance** says what to expect on forward guidance. **Key metric** names the most important sub-headline metric to watch. **Stock catalyst** describes what would move the stock up or down post-print, meaning after the results are released. **Key debate** states what bulls and bears disagree on.